Data at rest, data in motion and data in use are all covered by an active control layer that spans Claude environments, as Cyera claims on its Claude Marketplace listing. At each interaction point, the company says, that layer supplies visibility, governance and control on a continuous basis. The product that establishes it is Cyera Agent Guardian.